**Audit, data, integration and key tools in the Automox MCP server**

The Automox MCP (Model Context Protocol) server for Claude includes tools for auditing, data, integration and key management. Its Claude marketplace listing shows `audit_events_ocsf`, `audit_trail_user_activity`, `create_data_extract`, `create_webhook`, `create_global_api_key`, `delete_global_api_key`, `create_user_api_key`, `delete_action_set` and `delete_action_sets_bulk`. These nine belong to the 133 MCP tools that the server exposes across 18 domains.